**Replacing a guessed token allowance with a measured one**

Picking a round number for an agent's loop allowance ignores how long its tasks really run. Suppose a support-ticket agent uses Claude Haiku 5.5. The team replays a representative set of tickets with no allowance configured, logs each ticket's total token spend, and finds the 99th percentile. That figure is the starting point, to be raised or lowered after watching how the model's behavior shifts. It goes into `task_budget.total`, which accepts 20,000 tokens at minimum, under the Claude Messages API beta `task-budgets-2026-03-13`.